**`/status` in Claude Code: the `Setting sources` line**

`/status` is a command you run inside Claude Code to see which settings sources are active. Its **Status** tab has a line called `Setting sources`, which names each place Claude Code is currently taking settings from, for example `User settings` or `Project local settings`. A settings file that is empty is skipped and does not appear on the line. After saving an edit to a file such as `~/.claude/settings.json`, run `/status` to confirm that Claude Code loaded it.